`C05HJKL6MNP` is what a developer at an aquarium copied from Slack for the exhibits channel, and she wants Claude's settings for it. Her script has no plan yet for a channel that turns up no match.

The Claude Tag API (beta, Claude Enterprise organizations only) reads a channel by its own identifier, which starts with `slch_`, such as `slch_011CZkZmRt4vNq8sHbYw2KdX`. She gets that identifier from a lookup by Slack ID. If the aquarium uses a Slack Enterprise Grid, she should also try the lookup with the Grid's ID.

With the `slch_` ID in hand, she reads the channel with `include_inherited` set to `true`. When no lookup finds the channel, the fallback is to read its workspace with inherited values instead. A channel that isn't set up stores no settings of its own, so it follows its workspace.